Aisha, a technical writer, wants exactly one new shortcut in Claude Code and nothing more. She learns best from finished samples and would like to see the smallest thing that still counts as a working package.

The plugin-structure skill, from the plugin-dev toolkit in anthropics/claude-plugins-official, includes three complete plugin examples: minimal-plugin.md, standard-plugin.md and advanced-plugin.md. The first fits her case. The minimal-plugin.md example shows the simplest possible plugin, with a single command and a minimal manifest. The manifest is the plugin's `plugin.json` file. The example also explains when to use this pattern, so Aisha can check whether her one-command idea belongs there.

If her needs turn out to be larger, standard-plugin.md shows a well-structured production plugin and advanced-plugin.md shows an enterprise-grade one.